**Extracting text or tables from a PDF**

Reading the text of a PDF page is done with `page.extract_text()`, and reading its tables is done with `page.extract_tables()`. For each of these tasks, the best tool according to the quick reference table in the research-agent demo's `pdf` skill is pdfplumber. That skill is published in Anthropic's claude-agent-sdk-demos repository on GitHub, and the code below prints every row of every table in a document.

```python
import pdfplumber

with pdfplumber.open("document.pdf") as pdf:
    for page in pdf.pages:
        tables = page.extract_tables()
        for table in tables:
            for row in table:
                print(row)
```